The recommended `max_tokens` value for agentic work on the Claude API is 64,000, where `max_tokens` is the length limit on one response. When losing a single attempt to a cutoff would be costly, the value goes up to 128,000, which is the maximum. Two practices accompany caps this large: stream the response, and handle a response that ends with `stop_reason: max_tokens` as a failure.